**Give me the step list for the model × effort walk on a frontier-hard eval. Where does it end?**

Each cell is one Claude model tier at one effort level, and the floor is the pre-registered quality bar. Replayed on a measured frontier-hard migration, the walk goes like this:

1. The entry cell, the starting tier at low effort, fails the floor.
2. The same tier at medium effort passes by one point. That margin is inside the noise bar, so the cell gets a second run before it becomes the incumbent, the cheapest passing cell so far.
3. The walk steps down to the mid tier at low effort.
4. On a fail there, it would step right to the mid tier at medium effort and stop.

The mid tier's high cell is pruned unrun, because it is priced above the incumbent.